Three runs of one eval case, two passing and one failing, collapse into a single table cell in the hillclimb `report.html` of the Claude API skill. That cell reads `67% (2/3)`, the pass rate across repetitions, which is the format for a binary metric whenever `reps > 1`. Had the metric been a float, the report would have given the average and spread of the scores as `mean ± sd`.